Kwame is building a recipe-planning app on the Claude API. He signed up on his own, without a contract, and pays by card. Looking over his charges, he asks himself where Anthropic gets the location that it uses to work out tax.

For self-serve Claude API customers, meaning those in usage tiers 1-4, the billing address is tied to the payment method. The address that belongs to Kwame's card is the billing address of his account, and the billing address determines how taxes are calculated on his purchases.

Changing it means updating the payment method under Settings > Billing in the Claude Console, using the pencil icon to the right of the current card number. Customers on paid API contracts have a different arrangement and edit the address directly under Settings > Billing > Billing Addresses in the Claude Console.